Ending a self-hosted Claude Managed Agents session (beta) from an operations machine takes a lookup first and a stop call second. The Python stop call reads a work item ID from the environment:

```python
import os

import anthropic

client = anthropic.Anthropic()

work = client.beta.environments.work.stop(
    os.environ["ANTHROPIC_WORK_ID"],
    environment_id=os.environ["ANTHROPIC_ENVIRONMENT_ID"],
)
print(work.state)
```

Nothing fills in that ID for you away from the worker host. Get it from List Work Items using the environment key (the organization API key is rejected there) and assign it to `ANTHROPIC_WORK_ID` before running the script.